**Q: I've got the ID of one federation issuer on the Claude platform and I'd like to look at it first, then change it. Which calls do I use for reading and for editing?**

In the Claude platform's beta organization API, both calls target the issuer's own path, with your ID in place of `{federation_issuer_id}`:

```
GET  /v1/organizations/federation_issuers/{federation_issuer_id}
POST /v1/organizations/federation_issuers/{federation_issuer_id}
```

Get Federation Issuer is the **GET** request, and Update Federation Issuer is the **POST** request on that same path. Authenticate each with an OAuth access token that has the `org:admin` scope, since Admin API keys are not accepted on these endpoints.